A startup makes a dictation tool that turns a nurse's visit notes into chart entries. Claude reads the note and calls a `save_entry` function with typed fields. The developer must decide which part of the request should hold the patient's details: the function definition or the conversation.

With strict tool use on Claude Platform (`strict: true` on a tool, so inputs follow its JSON Schema), protected health information (PHI) should appear only in message content. That means prompts and responses, where it is protected under HIPAA safeguards.

In this Python SDK call, `visit_note` is a string holding the dictated text:

```python
client = anthropic.Anthropic()
response = client.messages.create(
    model="claude-opus-5-6",
    max_tokens=1024,
    messages=[{"role": "user", "content": visit_note}],
    tools=[{
        "name": "save_entry",
        "strict": True,
        "input_schema": {
            "type": "object",
            "properties": {"summary": {"type": "string"}},
            "required": ["summary"],
            "additionalProperties": False,
        },
    }],
)
```

The schema stays free of patient data because cached schemas do not get the same PHI protections.